A developer porting a tool loop from Java or PHP may expect a parameter change to discard the current turn, since `setNextParams()` in Java and `setMessagesParams()` in PHP make those runners skip their automatic append. That expectation fails in one of the Claude API's SDKs. There, the assistant message and tool results are appended unconditionally, and editing the request parameters leaves that step in place. This is the Go SDK's beta tool runner, whose parameters live in the `runner.Params` field.